Token and certificate are already in the cluster for a board-game shop's rules assistant, and the developer wants a trial run against the sample MCP server before touching real ones. He is provisioning the Helm chart for MCP tunnels on Claude Platform (research preview) manually, without Workload Identity Federation, and has been guessing at the configuration file.

He can fetch the chart's defaults instead:

```bash
helm show values \
  oci://us-docker.pkg.dev/anthropic-public-registry/charts/mcp-tunnel \
  --version 2.1.0 > values.yaml
```

Then he sets five things: setup off, the two Secret names, the tunnel domain recorded from the Claude Console, and the routes.

```yaml
setup:
  enabled: false

external:
  tunnelTokenSecretName: mcp-tunnel-token
  serverCertSecretName: mcp-tunnel-cert

gateway:
  config:
    tunnel_domain: YOUR_TUNNEL_DOMAIN_HERE
    routes:
      echo: http://hello-mcp:9000
```

Each route maps a name to an upstream MCP server's address. A real server gets an entry such as `docs: http://docs-mcp.internal:8080`.